**How would you write a test that thinking survives compaction on the Claude API?**

Use one model that runs the prefix check throughout, such as `claude-fable-5-1`. The prefix check validates returned thinking blocks against the conversation that produced them. Send both beta headers, `compact-2026-09-04` and `thinking-binding-controls-2026-08-01`, then:

1. Run a short conversation with thinking turned on.
2. Compact the older turns, leaving out at least one turn that contains a thinking block. That is your kept turn.
3. Send a request whose messages are the compaction block, then the kept turn, then a new `user` message, in exactly that order. Set `thinking.block_binding.prefix_mismatch_behavior` to `"error"`.
4. Inspect what comes back.

A pass is a 200 response with an empty `input_transformations` array. A 400 error about a block bound to a different conversation means the thinking didn't hold.